When the Claude Code CLI is connected to VS Code, running `/mcp` doesn't list the server that carries the connection. It stays hidden because the Claude Code VS Code extension runs it locally and there is nothing for the user to configure. Hidden does not mean ignorable: if your organization keeps an allowlist of MCP tools in a `PreToolUse` hook, the hook should take this server's tools into account. The server is the local MCP server named `ide`.